# How to configure plugins and MCP servers in Claude Code 2.1.285

Claude Code, Anthropic's terminal coding tool, can be extended with plugins and with MCP servers, which supply tools to a session. These steps use behavior introduced in version 2.1.285.

**1. Set a bundled server's options during install.** A plugin can bundle an MCP server as a `.mcpb` file. `claude plugin install --config` accepts that server's own settings in the form `<server>.<key>=<value>`. With its settings supplied at install time, the server starts without a visit to `/plugin` → Configure.

**2. Inspect or update a plugin's options.** The first command below lists the plugin's options and shows which ones are unset. The second saves new values, which it reads from stdin.

```bash
claude plugin configure <plugin>
claude plugin configure <plugin> --values-stdin
```

**3. Check how each tool loads.** A server that comes from `--mcp-config`, the Agent SDK or a plugin can be set to `alwaysLoad`. An individual tool can also carry its own flag, `_meta['anthropic/alwaysLoad']`. Since 2.1.285, a tool that sets this flag to false stays deferred even though its server is set to `alwaysLoad`. If one tool on such a server remains deferred, look at its `_meta` value.

**4. Avoid the reserved server name.** The name `widgets` became reserved in cloud sessions and on self-hosted runners. In those two environments, your own MCP server under that name no longer loads. The same is true of a close spelling such as `widgets_`, so appending an underscore does not solve the problem. Rename the server to something different.